The `memory_store` resource type follows a different attachment rule from `file` and `github_repository` in Claude Managed Agents (beta). A memory store joins a session during creation, through `POST /v1/sessions` (`client.beta.sessions.create` in Python and TypeScript), and at no later point. The session resources endpoint, `POST /v1/sessions/{session_id}/resources`, handles `file` and `github_repository` resources and does not add memory stores to a session that already exists.